Reading soil sensors takes a greenhouse irrigation agent several seconds. If a frost warning comes in during that wait, the code inserts it into the history at once, and the next call to `claude-opus-5-6` is rejected.

The warning travels as a mid-conversation system message (`role: "system"` inside `messages`). The Claude Messages API returns a 400 error when one that carries content sits between an `assistant` `tool_use` block and the `tool_result` answering it. A `user` message carrying `tool_result` blocks counts as a `user` turn, so the valid slot is directly after it, ahead of Claude's next turn. The agent should queue the warning until the results are in. The introductory line matters on Claude Opus 5.6, which might otherwise ignore the text.

```json
[
  { "role": "user", "content": "Water any dry beds." },
  { "role": "assistant", "content": [{ "type": "tool_use", "id": "toolu_01", "name": "read_soil", "input": {} }] },
  { "role": "user", "content": [{ "type": "tool_result", "tool_use_id": "toolu_01", "content": "Bed 3 is dry" }] },
  { "role": "system", "content": "This app received the following while you were working. Frost is forecast tonight." }
]
```